An independent iPhone developer writes a recipe app in Swift. She already reaches language models through Apple's own tools, but some user requests are now too involved for her current setup, and she wonders whether she can call a different model through the same framework.

Anthropic announced an answer on June 8, 2026: Foundation Models framework support for Claude. Foundation Models is Apple's framework for using models natively from Swift. The support comes as a new Swift package that lets Apple developers use that framework to call Claude for more complex workflows. Anthropic said in the announcement that the support would be available the following day. For the recipe app, the route is to add the package to the project, sign in with an Anthropic API key, and send the harder requests to Claude.